**Filling in a feature matrix for the Claude API. What do I put under "retention" for Agent Skills?**

Put "standard policy, not ZDR-eligible." Agent Skills, the folders of instructions, scripts, and resources that you attach to a Messages API request through the `container` parameter, are not eligible for zero data retention (ZDR) when used through the API. Skill data is retained according to the standard retention policy.

If the matrix has a neighboring column for release status, the value there is stable. Keep the two cells separate, because they describe different things: one is the feature's availability, and the other is how Skill data is retained.